**What are the basic create, read, update and delete calls for Zoom Phone auto receptionists? Any catch on delete?**

There is one condition to notice: the delete operation, `deleteAutoReceptionist`, is summarized as "Delete a non-primary auto receptionist." The Phone reference in the Zoom plugin for Claude lists the basic Zoom Phone API calls in two places. GET and POST on the collection path list and add auto receptionists. GET, PATCH and DELETE on the path containing `{autoReceptionistId}` read, update or delete one of them:

```
GET    /phone/auto_receptionists                       listAutoReceptionists
POST   /phone/auto_receptionists                       addAutoReceptionist
GET    /phone/auto_receptionists/{autoReceptionistId}  getAutoReceptionistDetail
PATCH  /phone/auto_receptionists/{autoReceptionistId}  updateAutoReceptionist
DELETE /phone/auto_receptionists/{autoReceptionistId}  deleteAutoReceptionist
```